Mid-season, a fantasy-football advice app discovers that its code adds a tool partway through chats, and on Claude Fable 5.2 those chats now end in 400 errors. The proper fix is a week away, and users need answers today.

The errors come from the prefix check, which fails when `system`, `tools`, or earlier messages change mid-conversation and thinking blocks are sent back. The setting `thinking.block_binding.prefix_mismatch_behavior` decides what happens next. Its default is `"error"`. Setting it to `"drop_block"` makes the API drop the affected thinking blocks and continue without that reasoning. The setting needs this header:

```text
anthropic-beta: thinking-binding-controls-2026-08-01
```

That carries the app through the week, but it is a stopgap and not a long-term setting, because dropping blocks can raise output tokens. Once the edit is fixed and a mismatch can only mean a bug, production should be back on `"error"`.